**Decision Guide: Choosing an Instrumentation Component in the Honeycomb Plugin**

The Honeycomb plugin, found in the Claude plugin marketplace, has four components concerned with instrumentation, meaning the code that makes an application emit telemetry. Three are skills, each listed with trigger phrases that describe the requests it answers, and one is an agent. The right choice depends on where the application stands today.

**The application still uses Honeycomb Beelines.** Choose the beeline-migration skill. Beelines are End of Life, and this skill covers the move from them to OpenTelemetry. Requests such as "migrate from Beelines", "migrate to OTel" or "replace Beelines" match it.

**The application needs OpenTelemetry set up or extended.** Choose otel-instrumentation. It handles OpenTelemetry SDK setup, custom instrumentation and sending data to Honeycomb. Its trigger phrases include "instrument my app", "add tracing", "set up OpenTelemetry" and "add custom spans".

**The application is a GenAI or LLM application.** Choose otel-genai-instrumentation, which deals with instrumenting GenAI/LLM applications with OpenTelemetry for Honeycomb. Content capture and agent failure detection are part of its scope. The phrases "instrument my GenAI app" and "add tracing to LLM calls" belong to this skill.

**The goal is better observability overall, and the code needs checking against the data.** Choose the instrumentation-advisor agent. It is meant for users who want to improve their application's observability. The agent scans the codebase autonomously and analyzes it against what Honeycomb actually receives.

Similar wording can point to different skills: "add tracing" is listed under otel-instrumentation, while "add tracing to LLM calls" is listed under otel-genai-instrumentation.